**Q: How does the returns-analysis skill define MOIC and IRR? I keep mixing them up.**

The returns-analysis skill in Anthropic's anthropics/financial-services repository gives these formulas for private equity deals:

```
MOIC = Exit Equity Value / Equity Invested
IRR = solve for r: Equity Invested × (1 + r)^n = Exit Equity Value (adjust for interim cash flows)
```

MOIC, the multiple on invested capital, is a plain ratio of what the equity is worth at exit to what was put in, and time does not appear in it. IRR, the internal rate of return, is the rate r at which the invested equity compounds over n periods to reach exit equity value. The skill says to adjust that calculation for any interim cash flows.